Exported transcripts from Claude Tag (beta API, Claude Enterprise only) name a channel by its agent ID, which matters when you need to save them before the channel is gone. Export the ones you have to keep, and look over the channel in claude.ai for things Terraform doesn't display, like its plugins. Do both ahead of a Terraform channel replacement, meaning a change to `slack` on the channel resource, since the new channel starts without that configuration, the sessions, or the memory.